Two refused publishes are the limit for a Claude for Manufacturing skill saving open work: at that point it gives up and shows the block in the reply, marked not saved. A refusal caused by a newer version is never overridden by force. The skill reads the page again, runs `install`, repeats just the `put` from the current run and retries. Any unconfirmed save is labelled "Not saved to your Open work page: [reason]", with the block and form printed. A skill may tell the person "saved to your Open work page" only when the current run got `ok: true` from `saved`.